To control how much of a large file is shown before truncation when it is viewed with the Claude API text editor tool, set the `max_characters` parameter. The parameter is optional. It arrived on July 28, 2025 with the updated tool version `text_editor_20250728`, which also corrected some issues found in the earlier text editor versions.